**I got a "Settings Warning" in Claude Code over one bad permission rule. That means my whole settings.json is disabled, right?**

No, the rest of the file still applies. Claude Code raises a Settings Warning when only individual entries fail, for example a malformed permission rule or a hook event name it doesn't recognize. It skips those specific values and keeps everything else in the file in effect.

You may be thinking of a Settings Error, which is the report for a user, project, or local file with invalid JSON or a value the schema rejects. With a warning, only the failed entries are lost, although a skipped rule isn't doing its job until you correct it. Run `claude doctor` to list what was rejected.